**Internal help contacts in Claude organizations**

Members of a Claude organization sometimes have questions that their own company has to answer, such as questions about access, about seats, or about a feature the organization manages. The internal help contact is the person or team inside the organization designated for those questions. The setting exists on Team and Enterprise plans, and two roles can configure it: Primary Owners and Owners.

By default, a member who opens Settings > Account finds the name and email of the organization's Primary Owner. Once an internal help contact is set, that contact takes the Primary Owner's place on the page. An organization whose IT team handles seat requests can therefore point members to that team instead of to the Primary Owner.

The setting changes what members see and leaves authority where it was. The Primary Owner remains the same person, and nobody's role or permissions change, including those of whoever is named as the contact.

A similarly named feature is easy to confuse with this one. Support contacts, on Enterprise plans, control who can reach Anthropic's human support team. The internal help contact is separate from support contacts and points inward, to someone within the organization whom members ask about access, seats and managed features.